Only one discovery behavior was taken away when Claude.ai changed how it finds OAuth authorization server metadata for Model Context Protocol (MCP) servers on January 8, 2026: the path-aware fallback. Looking up metadata at the root location `/.well-known/oauth-authorization-server` works as it did before, and so do the default endpoints `/authorize`, `/token` and `/register`. Anthropic's draft deprecation announcement in anthropics/claude-ai-mcp names these root-based discovery and default endpoint conventions and lists them as unchanged.